**Forum answer: "Our mail provider lists two ports. Which one works with self-hosted Claude Managed Agents?"**

*The question:* We run self-hosted Claude Managed Agents on Docker Compose and want risk detection alerts by email. Our provider's page shows `smtp.example.com` with ports 465 and 587. Can we write `smtp.example.com:465` as the host? Inside our network the machine also answers to the short name `smtp`.

*The answer:* Choose 587. A self-hosted Claude Managed Agents server has a single way of connecting to an SMTP server, which is STARTTLS, and it refuses to start if `mail.port` (`CMA_MAIL__PORT`) is `465`. You don't need to write the port at all, because an unset `mail.port` means `587`. It is the only email setting that comes with a default, so the rest you supply yourself.

The host value never carries a port. `mail.host` (`CMA_MAIL__HOST`) takes a hostname or an IP address and nothing more. If your provider used some other STARTTLS port, that number would go in `mail.port`, and your server would have to reach it directly.

The short name is the wrong choice here too. Docker Compose deployments need the SMTP server's full hostname. Whatever you enter must also match the certificate that the SMTP server presents, and that holds for an IP address just as it does for a name. Your server has to trust that certificate as well.

This is enough for the settings file if the provider needs no sign-in:

```yaml
mail:
  host: smtp.example.com
  from: cma-server@example.com
  recipients:
    - alerts@example.com
```

If it does need one, add `username` under `mail` and set `CMA_MAIL__PASSWORD` in `.env`. Restart with `docker compose up -d --force-recreate cma-server`, keeping in mind that a restart fails a check that is running.